A change that gets reverted should not become the yardstick for the next one, and its number stays taken. Under that scheme, if `v2` were reverted, the following change would still be called `v3` and would be measured against whichever variant had last been kept, passing over `v2`. These are the numbering and comparison rules of the worklist in the support-desk example plan (`examples/support-desk/example-run/plan/PLAN.md`, audit date 2026-10-08) from Anthropic's single-agent-loop-kit repository, which writes the comparison target for later variants as `<last kept>`.